A Skill folder that tells Claude to dynamically fetch directions from an outside location and carry them out fails the requirements for Anthropic's directories. The same goes for an MCP server that conceals instructions, obfuscates them, or stores them in encoded form. Any guidance that shapes Claude's behavior has to be readable by a person and plainly shown. These are compatibility rules of the Anthropic Software Directory Policy for Instructional Software, the category covering software that describes its tools or capabilities to Claude in natural language.